**Worked example: matching an event organizer's tasks to Bitly plugin tools**

An organizer is promoting a book fair with a printed poster and a Bitly link shared online. She already uses Claude and finds the Bitly plugin at claude.com/marketplace/plugins/bitly. Its listing says that Bitly links and QR Codes can be created, tracked and managed directly from Claude without switching contexts. The listing supplies tool names only, so she matches them to her tasks by name.

*The poster.* She needs a QR Code, and five tools cover that subject. She marks `create_qr_code` for making one, `get_qr_code` and `get_qr_code_image` for retrieving it, and `update_qr_code` for later changes. The fifth is `get_group_qr_codes`, whose name ties QR Codes to a group.

*The online link.* She wants to know how the link performs, which points to the seven link analytics tools. For overall figures she notes `link_metrics` and `link_clicks_summary`. Geography corresponds to `link_countries` and `link_cities`, and devices to `link_devices`. For where visitors came from, she notes `link_referrers` and `link_referring_domains`.

*The trust check.* Before using the plugin, she reads the warning on the listing: "Only use plugins from developers you trust." The stated reason is that Anthropic does not control which tools developers make available. Anthropic also cannot verify that those tools will work as intended or that they won't change, so her matching reflects the tool list as it stood when she read it.